A round trip from Claude Opus 5.5 to Claude Sonnet 5.5 and back failed on the return leg when each model had its own fixed system prompt or tools, as observed on the Claude API on 2026-12-16. Moving from Sonnet 5.5 up to Opus 5.5 failed at the switch itself. In each case the 400 concerned a thinking block that Sonnet 5.5 had produced. Those failures occurred with the preserved-thinking setting `prefix_mismatch_behavior` at `"error"`; at `"drop_block"`, the API discarded just the blocks from the other model.